**Do Claude Tag domain entries govern all of Claude's network traffic, including pages it fetches and packages it installs?**

They don't. A Bundle's domain entries take effect only on requests routed through Agent Proxy. In an environment that Anthropic hosts, several kinds of traffic answer to the environment's network access setting instead: pages Claude opens with its fetch tool, plain HTTP requests, and some package installs. An allow or block entry neither opens nor closes those. To change how they behave, look at the environment's network access setting rather than the Bundle's domain list. Domain entries are part of the Claude Tag API, a beta restricted to Claude Enterprise organizations.